**Decision guide: a credential or a domain for a Claude Tag Bundle**

A Claude Tag Bundle, an object that can be attached to Slack channels and workspaces, has two mechanisms that affect which hosts its sessions reach. The beta Organization API creates each with its own request:

```
POST /v1/organizations/claude_tag/bundles/{bundle_id}/credentials
POST /v1/organizations/claude_tag/bundles/{bundle_id}/domains
```

**When the requests must carry a credential,** Create Bundle Credential is the endpoint to call. Sessions using the Bundle gain access to the credential's hosts and paths, every HTTP method is covered, and Claude Tag adds the credential to those requests.

**When a named host should be allowed,** Create Bundle Domain stores a rule called a Bundle Domain. By default the allowance covers only `GET`, `HEAD` and `OPTIONS`. It also stops other methods that only the environment allowed, so a method outside those three can cease to work.

**When requests should be blocked,** Create Bundle Domain is again the endpoint, because it both allows and blocks requests in the sessions that can use the Bundle. A block is not final, since a Bundle attached closer to the channel can override it.

**When the traffic is Claude's fetch tool, or an API request or Git operation on GitHub,** neither mechanism applies in an Anthropic-hosted environment.

Existing rules can be checked beforehand with List Bundle Domains, a `GET` on the domains path that lists the allowed and blocked hosts newest first by `created_at`. Should Create Bundle Domain time out or fail with a 5xx error, it can be sent again, and it returns 409 if the Bundle Domain was stored.